A drug safety associate finds that a participant's reaction does appear in the trial's reference documents, but only as something seen with related medicines, never with the drug being tested. She is unsure which label to give it. Under the definition in the clinical trial protocol template of Anthropic's anthropics/healthcare repository, part of its clinical-trial-protocol skill, the reaction is "unexpected".

The term covers adverse events or suspected adverse reactions that the Investigator's Brochure (IB), package insert or device labeling mentions as occurring with a class of drugs or other medical products, or as anticipated from pharmacological properties or other characteristics of the study intervention, but does not specifically mention as occurring with the particular study intervention under investigation. This fits the template's rule that expectedness rests on previously observed events. Her test is whether the document ties the reaction to this intervention itself.